**Q: Bot PR is a draft, checks are red, PR Steward silent. Fix?**

Claude Code's PR Steward doesn't start by itself on a draft from a listed bot (one in `bot_authors` in `.claude/skills/steward/SKILL.md`) unless the repository's **Steward** option is **On (including drafts)**.

With plain **On**, mark the pull request ready for review. Because your checks have already failed, also comment `@claude steward` from an account with write access.

If you want PR Steward to start on drafts by itself, someone with the Owner role or the Claude Ship Admin permission can go to **Organization settings > Claude Ship**, click **Edit** beside the repository and select **On (including drafts)**. That option covers people's draft pull requests in the repository as well.